**Planning a CA replacement on a Claude Enterprise MCP tunnel that's been live for months. Any egress to check first?**

Confirm that the `setup` component can still reach `api.anthropic.com` on 443 TCP. `setup` is the tunnel stack's setup component, and it makes that connection every time it runs with a setup token. A later CA replacement counts as one of those runs, so the requirement doesn't end with the original deployment. If someone removed the rule during a firewall cleanup, restore it before you begin. The rule is separate from the runtime rule for the tunnel client, which covers `elm.relay.anthropic.com` and `maple.relay.anthropic.com`, so a healthy running tunnel doesn't prove that `api.anthropic.com` is reachable.